Picking the correct workspace isn't the only thing a platform does with each request when it offers its customers zero data retention (ZDR) on Claude's Covered Models under Legacy ZDR. Customers who are eligible for ZDR are marked as eligible on their profiles. Every request the platform makes on behalf of a customer must also include an identifier for that customer, namely the customer's user profile ID.